**Matching a spend limit activity to the Admin API**

When you need to match a spend limit event from Anthropic's Compliance API with a limit returned by the Admin API, compare the tagged ID, which looks like `"spl_01..."`. Activities from `GET /v1/compliance/activities` that record a limit's creation, update or deletion can give it in `tagged_spend_limit_id`. If you want the limit's UUID instead, the `platform_spend_limit_updated` and `platform_spend_limit_deleted` activities can supply it in `spend_limit_id`. Both fields are optional and may be null.